Cmd+Shift+B (Ctrl+Shift+B on Windows) makes a quote block in Claude Docs, and Cmd+Option+C (Ctrl+Alt+C on Windows) makes a code block. Shift+Return, written Shift+Enter for Windows, adds a new line inside the same block. The code block shortcut is separate from Cmd+E (Ctrl+E on Windows), which is the Code shortcut among the text formatting keys.